The choice of federation path to the Claude API can follow from what a host already runs. A bare-metal machine, a virtual machine or a Kubernetes pod served by SPIRE Agent can use its SPIFFE identity through Anthropic's Workload Identity Federation (WIF) with SPIFFE. Where a Kubernetes cluster has no SPIRE deployment and you want to rely on the projected service-account tokens that the cluster natively provides, the matching option is WIF with Kubernetes.